**We're putting a chat panel into our Windows app on the Zoom Video SDK, and we'd also like the clients to pass little custom signals around. What do I listen for on the receiving end?**

`IZoomVideoSDKDelegate`, the SDK's callback interface, covers both, per the Windows API reference in the partner-built Zoom plugin of Anthropic's knowledge-work-plugins repository. Its three chat callbacks all take an `IZoomVideoSDKChatHelper*` first: `onChatNewMessageNotify` adds the message, `onChatMsgDeleteNotification` adds a message ID and a delete type, and `onChatPrivilegeChanged` adds the privilege. Custom signaling uses the command channel, whose callbacks are `onCommandReceived` and `onCommandChannelConnectResult`.

```cpp
virtual void onChatNewMessageNotify(IZoomVideoSDKChatHelper* pChatHelper,
                                   IZoomVideoSDKChatMessage* messageItem) = 0;
virtual void onChatMsgDeleteNotification(IZoomVideoSDKChatHelper* pChatHelper,
                                        const zchar_t* msgID,
                                        ZoomVideoSDKChatMessageDeleteType deleteBy) = 0;
virtual void onChatPrivilegeChanged(IZoomVideoSDKChatHelper* pChatHelper,
                                   ZoomVideoSDKChatPrivilegeType privilege) = 0;
virtual void onCommandReceived(IZoomVideoSDKUser* sender, const zchar_t* strCmd) = 0;
virtual void onCommandChannelConnectResult(bool isSuccess) = 0;
```